THIRD_PARTY_NOTICES.md is the file in Anthropic's anthropics/skills GitHub repository that sets out attribution notices for third-party software that may be contained in portions of the product. One listed component is FFmpeg 7.0.2, copyright (c) 2000-2024 the FFmpeg developers, which appears under the GNU General Public License v3.0 (GPLv3). For that reason the file reproduces the full GPLv3 text, headed "Version 3, 29 June 2007".